**Stopping the morning report without losing one-off runs**

Tomás manages a warehouse where an agent compiles an order report every weekday at 9am. During a two-week stock count he wants the automatic report to stop, yet he may still need one on demand. He assumes that he has to keep a second, unscheduled copy of the job.

A copy isn't needed. His job is a Claude Managed Agents deployment (a beta feature), which binds an agent to an environment, initial events and an optional cron schedule. While a deployment's `status` is `"paused"`, autonomous triggers are suppressed, so the schedule starts nothing, but manual runs are still permitted. After someone invokes the pause endpoint on the deployment, its object includes:

```json
{
  "status": "paused",
  "paused_reason": { "type": "manual" }
}
```

`paused_reason` is non-null exactly when `status` is `"paused"`.